**`get_context_usage()` and `session_id`**

`get_context_usage()` is a method of `ClaudeSDKClient` that version 0.1.52 of the Claude Agent SDK for Python added for querying context window usage by category. `session_id` arrived in the same version as an option on `ClaudeAgentOptions`, and it allowed a caller to specify a custom session ID.

```python
options = ClaudeAgentOptions(session_id=my_session_id)
```